Someone who wants Claude to check a US healthcare provider's National Provider Identifier (NPI), pull up the matching record, or search for providers needs Claude to reach NPPES, the National Plan and Provider Enumeration System run by CMS. That access comes from the NPI Registry connector. It covers providers in the United States and is built on Claude's support for remote connectors. The records it returns do not establish that a provider is licensed.